Two features ship in the same release at a legal-drafting software company: users will log in with their Claude accounts, and the same OAuth app will offer Linked billing. The release manager has a launch checklist for login alone and wonders whether it still fits.

The answer is a different checklist. A Sign in with Claude OAuth app that also offers Linked billing is tested and published through the Linked billing procedure, not the sign-in-only one. Only a confidential client, meaning an app whose back end authenticates it with a signed JWT or a client secret, can add Linked billing.

The sign-in rules stay in force for that app. For example, each app receives a different user identifier (`sub`) for the same person, so sign-in should stay on one production app. Sign in with Claude is in beta, and its behavior can change.